**Q: My app is built on the Claude Agent SDK, and I'd like my own code to be the thing that says yes or no when the agent wants to use a tool. Is there somewhere to plug that in?**

Yes, pass your function through `canUseTool` in TypeScript or `can_use_tool` in Python. This option takes your approval callback for tool calls, and it is how an application handles tool approval requests. It belongs in the session's options object, which is `Options` in TypeScript and `ClaudeAgentOptions` in Python.

Keep it distinct from two neighbouring options. `allowedTools` / `allowed_tools` is a list of tools whose calls are pre-approved, and `permissionMode` / `permission_mode` sets what the agent can do without approval. The `canUseTool` / `can_use_tool` option is the one that holds approval logic you write yourself.